Marco runs a catering company and would like to hand quotes and weekly numbers to an AI tool, but he fears an unnoticed mistake reaching a client. He wants to know how much to delegate, and when.

That fear matches Lina Ochman's second lesson from Anthropic's Claude SMB Tour, published September 10, 2026: owners use AI for important work but worry about accuracy. Ochman, Anthropic's Head of U.S. SMB, wrote that what resonated most was treating Claude like a new employee at first, building trust and confidence in its abilities over time. As it gains context on daily workflows and organizational needs, more can be delegated to be handled autonomously. One concrete habit came from Rick Smith, owner of Broadcast Blinds, who prompts Claude to flag when it is assuming versus knowing.